**A local MCP server with different paths on each system**

Hana supports a university research lab with Windows, macOS, and Linux machines. The lab's local MCP server is installed in a different place on each system, and she was about to create three near-identical entries for Claude Desktop 3P.

The Enterprise Admin Console lets one MCP server entry carry per-system values for four fields: **Headers helper script**, **Environment helper script**, **Command**, and **Arguments**.

1. Enter the Windows value in the entry's own field.
2. Click **macOS** under **Per operating system** in the same entry, and enter the whole macOS value in the field with the same name.
3. Do the same under **Linux** for Linux devices.

Each per-system value is entered in full. **Client secret helper script** works differently: an entry holds one path for it, so that case does need one entry for each operating system.